Letting a language model do something, or look something up, calls for a function that can be executed. A Model Context Protocol (MCP) server can offer such functions as one of its primitives, the fundamental building blocks it provides to models. Under the 2026-07-28 MCP specification, executable functions for performing actions or retrieving information are called Tools.